**Does C# generate the tool schema like Python's decorator does?**

*In Python I put `@beta_tool` on a function and the schema gets derived from its arguments and docstring. I assumed a `BetaRunnableTool` in the Claude C# SDK would read my delegate the same way. Where does its schema come from?*

You write it by hand. With the C# SDK's tool runner (beta), which automatically runs tools when Claude calls them, the JSON schema is an `InputSchema` object on the tool's `BetaTool` definition. `Properties` is a `Dictionary<string, JsonElement>` keyed by parameter name. Each value can be made by passing an anonymous object to `JsonSerializer.SerializeToElement`. Mandatory parameters are listed in `Required`.

```csharp
var schema = new InputSchema
{
    Properties = new Dictionary<string, JsonElement>
    {
        ["location"] = JsonSerializer.SerializeToElement(
            new { type = "string", description = "The city and state, e.g. San Francisco, CA" }
        ),
    },
    Required = ["location"],
};
```